After one recorded call, a user may want its key moments, a follow-up email, a transcript, a summary with action items, or formatted minutes. Prompts such as "What were the key moments in the Northwind demo?" and "Draft a follow-up to Northwind based on the demo call." show how the first two could be requested from Claude. All five single-meeting uses are suggested in the Claude marketplace listing for the tl;dv connector, which gives Claude read access to meetings that the tl;dv recorder has captured.